**Reporting events of special interest in Anthropic's clinical trial protocol skill**

Anthropic's clinical trial protocol skill requires that all events of special interest, the intervention-specific events needing special monitoring, be reported to the sponsor within 24 hours. Their management follows protocol-specific algorithms. Device studies carry an extra rule: a device malfunction is reported immediately to both the sponsor and the manufacturer, and the device may have to be returned for analysis.